**Why a worktree isn't removed while work may be running**

Removing a worktree can be refused in Claude Code when a background subagent or a shell command might still be active inside it. This check was introduced in version 2.1.326, dated November 16, 2026, and Claude can get past it by passing `discard_changes`. The tool that performs the check before removal is `ExitWorktree`.